A Compliance Access Key's secret starts with `sk-ant-api01-`. When you create this credential for the Claude Compliance API on the API settings page in claude.ai, the full secret is displayed only once. Copy it right then and store it in your secrets manager. It should never go into source control or SIEM forwarder configuration.